Nadia has just joined a design agency and is writing her first Terraform file for its Anthropic account. She needs to say which organization it manages and doesn't know where to find the identifier.

The Anthropic Terraform provider takes it in `organization_id`, the UUID of the organization to manage. Nadia can read it in the Claude Console settings or by running `ant auth status` with the `ant` CLI.

```terraform
provider "anthropic" {
  organization_id = "00000000-0000-0000-0000-000000000000"
}
```

The argument is required when `platform` is `anthropic`, the default, and it isn't allowed on any other platform. It also acts as a check: the provider stops if the credentials belong to another organization. Setting `organization_id` to `unchecked` skips that check. Nadia still has a personal login on her laptop, so she enters the agency's real UUID.